Uploading every policy and template by hand is unnecessary when the files already sit in a tool like Google Drive. Claude can search and read them where they are, with the same permissions as the person using it. Whether it pauses for approval before an action, such as changing a record, depends on that person's permission setting. The Claude feature that links it to a team's existing tool in this way is called a connector.